**Headers of Delete Code Artifact**

Delete Code Artifact (`DELETE /v1/compliance/apps/code/artifacts/{artifact_id}`) in the Claude Compliance API lists two request headers. The `anthropic-version` header is a string, for example `2026-10-21`. The `x-api-key` header is also a string, and it is optional. A request without `x-api-key` can carry the compliance API key as a Bearer token in the `Authorization` header.

```
anthropic-version: 2026-10-21
```